**Worked example: a SaaS agreement with a new Polish counterparty, using Lawtern**

Suppose a lawyer receives a draft SaaS contract from a company the client has never dealt with. The lawyer uses Lawtern, a Claude marketplace plugin that pairs a package of law-firm skills (research, entity verification, contract analysis and editing) with a connector named Lawtern. That MCP connector connects to `mcp.lawtern.com` and supplies what the listing calls verified sources of Polish and EU law: legislation, case law, decisions, registers and calculators.

**Step 1: check the other side.** The `podmioty` skill ("entities") verifies a counterparty, client or company in registers. The lawyer can ask for the KRS extract and the history of representation. Other checks include CEIDG, REGON, the VAT White List (Biała Lista VAT) with the bank account, VIES, and beneficial owners in CRBR.

**Step 2: examine the substance.** The draft goes to `umowy` ("contracts"), which analyzes, audits for risk, edits and prepares contracts, annexes, settlements and terms and regulations under Polish law. SaaS is one of its named contract types, alongside B2B, IT, IP, NDA, body leasing and legal services.

**Step 3: refine the wording.** For the text itself there is `redakcja` ("editing"), which applies Lawtern's editing rules to Polish legal writing at the linguistic, stylistic and formal levels. Contracts and individual clauses both fall within its range.

At each step the lawyer reads the results under the condition that Lawtern's listing sets: answers are for information and do not amount to legal advice.